CSV and markdown copies of the review table are always written as fallbacks, while the main spreadsheet depends on what the team works in: Google Sheets or Excel (`.xlsx`), a choice Claude is instructed to ask about. For the destination, the options are the deal folder, Drive or any place the user names. These output rules come from the tabular-review skill of the corporate-legal plugin in Anthropic's claude-for-legal repository.